**Best Claude model for high-volume ticket classification? Needs to be fast and cheap.**

Claude Haiku 5.5, model ID `claude-haiku-5-5`. Among current Claude models it is both the quickest and the most cost-effective, and with effort set to `low` it handles simple, high-volume requests such as classification. With the Anthropic Python SDK, you set the effort level through `output_config`. In this function, `classification_prompt` is your prompt with the ticket text already inserted:

```python
import anthropic

client = anthropic.Anthropic()

def send(classification_prompt):
    return client.messages.create(
        model="claude-haiku-5-5",
        max_tokens=2048,
        output_config={"effort": "low"},
        messages=[{"role": "user", "content": classification_prompt}],
    )
```